Claude Fable 5.2, whose Claude API ID is `claude-fable-5-2`, is an Anthropic model built for demanding reasoning and long-horizon agentic work. It is not the suggested first pick for most workloads. Anthropic recommends beginning with the latest Claude Opus model and moving to Claude Fable 5.2 once your evals on a Claude Opus model, run at higher effort, still fall short of your requirements.